**I only want to turn the Compliance API *on*, which adds oversight. My API key should be fine for that, right?**

Not by default. `POST /v1/organizations/compliance_settings` turns the Compliance API on or off, and the Admin API lists it as a sensitive action in both directions because it affects how your Claude Console organization is monitored. Its neighbor in the security and monitoring group, `POST /v1/organizations/ip_allowlist`, replaces the organization's IP allowlist and gets the same treatment.

Send either request with an access token that has the `org:admin` scope. With an API key, you get a 403 and `api_key_sensitive_actions_disabled` unless an admin has turned on the exception for API keys. Unset `ANTHROPIC_API_KEY` as well, since the SDK and the `ant` CLI send the key when both credentials are set.